Successful runs are being logged as failures in a ski resort's lift-queue analyzer. The Go developer wrote the success check for one kind of code result, then copied the branch, comparison string included, to the other kind.

Claude's code execution results come in two block types in the Anthropic Go SDK, and each marks a successful, readable result with its own `b.Content.Type` string. `BashCodeExecutionToolResultBlock` uses `"bash_code_execution_result"`. `CodeExecutionToolResultBlock` uses `"code_execution_result"`, without the prefix. After the check, the fields match: output in `b.Content.Stdout` and the exit code in `b.Content.ReturnCode`.

```go
switch b := block.AsAny().(type) { // block comes from response.Content
case anthropic.BashCodeExecutionToolResultBlock:
    if b.Content.Type == "bash_code_execution_result" {
        fmt.Println(b.Content.Stdout, b.Content.ReturnCode)
    }
case anthropic.CodeExecutionToolResultBlock:
    if b.Content.Type == "code_execution_result" {
        fmt.Println(b.Content.Stdout, b.Content.ReturnCode)
    }
}
```

The second block type has one more non-error value, `"encrypted_code_execution_result"`, which has no readable stdout. Any other type means that `b.Content.ErrorCode` holds the failure.